`deny_reason` carries the words a blocked person sees. In Inference hooks, available only to Claude Enterprise organizations, Anthropic sends each governed request to the organization's AI security server, an HTTPS service that answers with an allow or deny verdict. On a denial, the server's `deny_reason` text is shown to the end user and truncated at 500 characters. It should therefore be brief, addressed to that person, and specific about the action they can take next.